Lena is a front-end developer designing the panel where an agent's questions appear to marketing staff. She needs to know what data her component will receive.

With the Claude Agent SDK, in Python or TypeScript, Claude asks clarifying questions through the `AskUserQuestion` tool, and the tool's input reaches the application's `canUseTool` callback. That input contains a `questions` array. Each question has four fields: `question`, the full text to display; `header`, a short label; `options`, the choices; and `multiSelect`, which says whether several selections are allowed.

```json
{
  "questions": [
    {
      "question": "How should I format the output?",
      "header": "Format",
      "options": [
        { "label": "Summary", "description": "Brief overview" },
        { "label": "Detailed", "description": "Full explanation" }
      ],
      "multiSelect": false
    }
  ]
}
```

Because `questions` is an array, Lena's panel loops over it and renders each entry in turn.